Rust support for Claude Platform on AWS is switched on with a feature flag on the `anthropic` crate:

```
cargo add anthropic --features aws
```

The service requires an AWS region and a workspace ID, whose environment variables are `AWS_REGION` and `ANTHROPIC_AWS_WORKSPACE_ID`. With those set, the expression that creates the client is `anthropic::platforms::aws::Client::from_env()?`.